# Troubleshooting: the self-hosted runner won't start after adding a proxy-authorization flag

**Applies to:** Claude Code self-hosted environments, in public beta on Team and Enterprise plans, with `--proxy-authorization-command` or `--proxy-authorization-file` (Claude Code v2.1.238 or later). These flags tell the runner, the process that hosts sessions in your network, where to read the `Proxy-Authorization` header for an egress proxy.

**Symptom:** the process refuses to start, and neither the proxy nor the control plane shows any contact from it. The runner validates the flags and their environment variable forms before it reaches either one.

**Cause 1: two token sources.** Only one of the flags may be set. Look through the environment too, because one flag on the command line plus the other flag's environment variable counts as setting both. Keep a single source.

**Cause 2: `--nested-model-access` is on.** Neither flag can be combined with it. Drop the proxy-authorization flag, or turn `--nested-model-access` off.

**Cause 3: no usable proxy URL.** At least one of `HTTPS_PROXY` and `HTTP_PROXY` has to contain an `http://` or `https://` URL. The variable names may be upper or lower case. A URL that lives only in `ALL_PROXY` does not count, since the runner ignores that variable in this check.

**Cause 4: the flag went to the orchestrator.** The `self-hosted-runner orchestrator` subcommand accepts neither the flags nor their environment variables. Remove them there and pass the flag to every runner that the orchestrator starts.

**Cause 5: a self-hosted Agent Proxy URL is also configured.** Setting `--agent-proxy-url`, or its environment variable, alongside either flag is rejected. When the runner sits behind an Agent Proxy, delete the proxy-authorization flag and give the runner a direct path to the Agent Proxy.